A retired schoolteacher named Gordon wants help tidying twenty years of family photos, but he worries that an assistant might shuffle files around while he isn't looking. His habit so far has been to ask for advice and then do every move himself.

Claude Desktop with the Filesystem Server connected addresses that worry. The Filesystem Server is a local Model Context Protocol (MCP) server that lets Claude read, create, move and search files in directories Gordon has chosen. Before Claude carries out any file system operation through it, Claude asks Gordon to approve, so the decision on every action stays with him.

Gordon's part is to read each request closely before approving it. When a proposed action makes him uneasy, such as moving a folder he wants left alone, he can deny it. Denying is always an option.